**Q: Updating one member of a Claude workspace through the API: I assume that's PATCH or PUT?**

Neither. The Claude Workspaces API updates a member with `POST`. All operations on a single workspace member share one path, which identifies the workspace by `{workspace_id}` and the person by `{user_id}`:

```
GET    /v1/organizations/workspaces/{workspace_id}/members/{user_id}
POST   /v1/organizations/workspaces/{workspace_id}/members/{user_id}
DELETE /v1/organizations/workspaces/{workspace_id}/members/{user_id}
```

`GET` is Get Workspace Member and retrieves the member. `POST` is Update Workspace Member and updates the member. `DELETE` is Delete Workspace Member and deletes the member. Be careful to include `{user_id}` when you update, since a `POST` to the shorter path ending in `/members` is Create Workspace Member instead.